A property-management company has a maintenance-scheduling agent on Claude Managed Agents. Its developer wants the agent's own definition to state where its model requests are served, so the answer doesn't depend on a workspace default that another team may edit. So far his only safeguard is a comment in the deployment notes.

The `inference_geo` field does this job. Placed inside the agent's `model` object, it pins the geography that serves the agent's model requests. It accepts two values, `"us"` and `"global"`:

```json
{
  "name": "Maintenance scheduler",
  "model": {"id": "claude-opus-5-6", "inference_geo": "us"}
}
```

Two conditions apply. The value is checked against the workspace's `allowed_inference_geos` allowlist, starting when the agent is saved. The model must also support geographic inference pinning, because setting the field on a model without that support returns a 400. With the field left unset, each request follows the workspace's default geography instead.